**Keeping a Zoom Linux bot working when conditions differ**

To stay resilient, a bot built on the Zoom Meeting SDK for Linux can follow four practices. It uses error codes to adapt its behavior, and it detects capabilities without assuming they are present. It keeps fallback authentication methods, moving from OBF to ZAK and then to password-only. It also always runs the matching `CanXXX()` check before an `XXX()` call. The Meeting SDK Linux guide in the partner-built Zoom plugin for Claude lists these four under the heading "Key Resilience Patterns".